Rafael builds internal tools for a newsroom, and editors keep asking him to handle individual people on the investigations desk's Claude project. One day he must check a reporter's membership, another day change it, and sometimes take someone off the project.

In the Claude API that project is a workspace, and one path identifies an individual workspace member by both `workspace_id` and `user_id`:

```
GET    /v1/organizations/workspaces/{workspace_id}/members/{user_id}
POST   /v1/organizations/workspaces/{workspace_id}/members/{user_id}
DELETE /v1/organizations/workspaces/{workspace_id}/members/{user_id}
```

The method selects the action. `GET` is Get Workspace Member and retrieves the member. `POST` is Update Workspace Member and updates the member. `DELETE` is Delete Workspace Member and deletes the workspace member. Removing someone from the organization is a separate endpoint, Remove User, at `DELETE /v1/organizations/users/{user_id}`, so Rafael uses the workspace path when an editor means only this project.